**Three steps from an unlabeled rule event to a current credential ID**

When a Claude Tag rule event doesn't say which Bundle credential it concerns, work through the Activity Feed:

1. Take its `rule_id` and look for a `ccr_agent_proxy_rule_created` event that shares it. The feed may not have recorded one.
2. Read `injected_credential_id` there. Domain entry events don't set it.
3. Check later `ccr_agent_proxy_credential_rotated` events for that value in `previous_credential_id`. A match gives the credential's new `id` in `credential_id`.

Only Claude Enterprise organizations can use the Claude Tag API, which is in beta.